An engineering manager at a logistics company is planning her team's maintenance work for the first quarter of 2027. Her developers rely on auto mode in Claude Code, and she wants to know whether any deadline could interrupt them.

There is one. Anthropic published a deprecation notice on December 18, 2026, saying that auto mode changes on February 16, 2027. From that date, auto mode will require server-side safety checks, and client-side checks will stop working.

The notice asks for two kinds of action before February 16, 2027: update the Claude products in use, and check any gateway that requests pass through. She should schedule both ahead of the deadline, since Anthropic makes them the condition for continuing to use auto mode.